Ibrahim's quarterly reports on a delivery app tend to be all bad news or all celebration, depending on the quarter. His team has asked for a report that shows both sides.

The metrics-review skill in Anthropic's Product Management plugin (GitHub repository anthropics/knowledge-work-plugins) gives each side its own part of the review.

Bright Spots describes what is going well: metrics beating targets, positive trends to sustain, and segments or features showing strong performance.

Areas of Concern describes what needs attention: metrics missing targets or trending negatively, early warning signals before they become problems, and metrics where the team lacks visibility or understanding.

The last item means a metric can be listed as a concern without falling. If nobody on Ibrahim's team understands why repeat orders behave as they do, that gap fits under Areas of Concern.